**Hosted service versus your own server: placeholder secrets**

Whether an agent's commands can call a service while holding only a placeholder for the secret depends on who runs the Claude Managed Agents server. For the hosted service, the guides state that the feature isn't supported with self-hosted sandboxes. A server that you host yourself does allow it, on one condition: the egress gateway (`cma-egress`) must be turned on, which it isn't by default. The feature is called an environment variable credential.